A conference-scheduling tool is choosing what organizers see while Claude fits talks into rooms: a paragraph, brief headings, occasional status notes, or nothing. The developer wants to know what the stream delivers for each choice before building the widget.

On the Claude API, the thinking `display` value decides what `thinking_delta` events, the streamed pieces of a thinking block, contain.

- For a paragraph, `"summarized"` sends the summary text. On some models, including Claude Opus 5.6 and Claude Sonnet 5.6, it arrives only after the reasoning ends.
- For headings, `"titles"` puts one thinking title in each event that has text.
- For status notes, `"updates"` sends text in progress update blocks and an empty string in reasoning blocks.
- For nothing, `"omitted"` sends an empty string in at least one event.

Even the silent option produces events, so the widget's handler must accept a delta with no characters in it.